**In the email agent from claude-agent-sdk-demos, can I pass a severity like 'error' to `notify` inside an action handler? I've seen it done somewhere.**

You probably saw it on the component side. The UI State and Components Specification for the email agent in `anthropics/claude-agent-sdk-demos` defines `notify` differently in two TypeScript interfaces. On `ComponentContext`, which components reach through lifecycle hooks, it accepts an optional second argument that can be `'info'`, `'success'`, `'warning'` or `'error'`. On `ActionContext`, the object passed to action handlers, the signature takes a message string and nothing else, so an action has no type argument to set.

```typescript
// ComponentContext
notify(message: string, type?: 'info' | 'success' | 'warning' | 'error'): void;

// ActionContext
notify: (message: string) => void;
```